Requests like "Extract an OpenAPI spec from this codebase", "Add NightVision scanning to my GitHub Actions pipeline" and "Triage the results from my latest NightVision scan" are suggested ways to start security work in plain language. Before trying them, the user installs the NightVision CLI and authenticates with their API token. These prompts are examples given for the NightVision plugin in the Claude plugin marketplace.